Out of habit, a developer of a smart thermostat backend follows every goal he hands an agent with a short "go ahead" chat message. He also has one reusable goal, "fixes the reported bug", and wonders where the customer's bug report belongs.

In Claude Managed Agents (beta), the goal is a `user.define_outcome` event, which carries a task description and a rubric. The agent starts working as soon as it receives that event, so he should not also send a `user.message` to kick it off. The "go ahead" message gets deleted.

His reusable goal is the one exception. An outcome worded that generally needs the bug report itself. He sends the report as a `user.message` first and the outcome second, both inside one `initial_events` array when creating the session.